Sessions on an SSH host might fail to start after computers updated to Claude Desktop v19.56994.1 (2026-12-22) if the host lacked the newly required Claude Code version. The risk applied to organizations that put Claude Code on SSH hosts themselves or delivered it from a mirror of their own. Avoiding it meant making Claude Code 2.1.355 available there ahead of the update. The SSH helper in that release matched the one from 19.39161.1.